A turn that mixes a client-side tool call with a server tool call, such as a web search, may deliver the server tool's result in a later response than the call itself. In Claude for Foundation Models (beta, Swift), the per-segment lookup `claudeServerToolActivity(for:)` then reports the call with `outcome` missing. To get call and result matched together, read the transcript-wide list, `claudeServerToolActivities`.